**The first events of a reply are missing: call order in Ruby Managed Agents code**

A script that posts a prompt to a Claude Managed Agents (beta) session and only afterwards starts listening can lose whatever happened in between, since the server-sent events stream carries nothing from before it was opened. Reversing the two steps closes that gap. Listen first, then send with `send_`, whose trailing underscore keeps it from shadowing `Kernel#send`. In the Ruby SDK, the listening call is `stream_events`.

```ruby
stream = client.beta.sessions.events.stream_events(session.id) # step 1

client.beta.sessions.events.send_(                             # step 2
  session.id,
  events: [{type: "user.message",
            content: [{type: "text", text: "Summarize the repo README"}]}]
)

stream.each { |event| puts event.type }                        # step 3
```